**Access Transparency appeared on a workspace where nobody asked for it. Which of our changes caused that?** *This is Claude Models on Google Cloud (Anthropic managed).*

Look for one of three changes to that workspace: Enterprise Frontier Safeguards (EFS, in beta) was turned on, a customer-managed key was attached, or Anthropic Human Review was turned off. Any single one turns on Access Transparency, the feature that records Anthropic personnel access to the data it covers. The same three triggers apply on Claude Platform.

It turns on one workspace at a time, and it can't be turned off afterward. If your company offers EFS to customers, different rules apply in the organization that carries those customers' traffic.